**Q: Enabled `compaction_control` in Python, agent uses server-side web search, history gets summarized way too early. Why?**

You have hit a limitation described in the Claude Cookbook tutorial of November 24, 2025. SDK-based context compaction, which swaps the conversation history for a summary when tokens exceed a threshold, does not work optimally with server-side sampling loops such as server-side web search tools. Cache tokens accumulate across those loops, so compaction can trigger prematurely, based on cached content rather than actual conversation history. The tutorial advises avoiding the feature for server-side sampling workflows until the limitation is addressed, and it also lists server-side extended thinking as a poor fit. Client-side tools, file operations, database queries and API calls work best. On Opus 4.6, the tutorial recommends server-side compaction instead.